**Q: My revenue was flat month over month. I assume the business-pulse skill still shows that as green, since nothing dropped?**

Correct. The business-pulse skill in Anthropic's Small Business plugin rates the month-over-month (MoM) revenue trend green at 0% or above, and its thresholds file spells that out as "flat or growing." Below that, a decline between -5% and 0% is yellow, and a drop of more than 5% (below -5%) is red. So a 3% dip from last month would come up yellow and an 8% dip would come up red. These cutoffs are defaults that the owner can edit.